When a website embedded in an MCP App in Claude fails to load and its server never got a request for the page, one explanation is that the origin wasn't allowed for that view. Claude has to allow a site's origin for the connector before the `<iframe>` can load it. A developer confirms this case in the developer console on the Claude page, where it shows up as a Content Security Policy error naming `frame-src`.